**Decision guide: does a request fit 3D Terrain Design for Games?**

The Claude marketplace listing for the plugin 3D Terrain Design for Games names the situations that its `3d-terrain-design-for-games` component is meant for. Three questions sort a request against them.

1. **Does the game need an actual location?** A developer who wants the landscape, terrain or heightmap (a record of ground elevation across an area) of a real place matches the component's stated use. The listing gives a mountain, an island and a canyon as the kinds of place that the plugin puts into a game, and the user picks one by naming it.
2. **Is a resemblance enough?** Terrain that should merely look like a real place is also within the stated use.
3. **Is the person asking where to look?** A question about where to get such terrain, or about which website or tool makes it, counts as well.

A yes to any of the three fits the component's description. The engine is the next thing to check, since the listing offers the landscape for Unity, Unreal Engine or Godot. A developer who is building a level in Godot around a real island, for example, meets both the first question and the engine check.

The plugin contains one more part besides `3d-terrain-design-for-games`. That second component is Pagespool for 3D Terrain, and the address it connects to is `api.pagespool.com`.